**Q: When a user ticks several boxes on an `AskUserQuestion` prompt in the Python Agent SDK, I assume the answer comes back as a list. Is that correct?**

It comes back as a string. The tool's `answers` field maps each question's text to an answer string, and on input the permission system populates it with the user's answers. For a multi-select question, the answer is the selected labels joined with commas. A list of labels is accepted on input, but it is coerced to that comma-joined form, so the output's `answers` is a `dict[str, str]`. The key is the full question text, not the short `header` label. This input value is accepted and converted:

```python
{"answers": {"Which checks should run?": ["Lint", "Tests"]}}
```